**Briefing: Claude for Outlook and Microsoft Graph access**

*What the access is for.* Claude for Outlook reads mail and calendar through Microsoft Graph. According to the consent documentation in the claude-for-msft-365-install plugin (GitHub repository anthropics/financial-services), the Graph token stays in the user's Outlook client and is never sent to the gateway or to Anthropic. For that reason the Graph consent is identical whichever cloud serves the model.

*What the admin approves.* A Global Admin opens the following URL and clicks Accept:

```
https://login.microsoftonline.com/organizations/v2.0/adminconsent?client_id=c2995f31-11e7-4882-b7a7-ef9def0a0266&scope=https://graph.microsoft.com/Mail.ReadWrite%20https://graph.microsoft.com/Calendars.Read%20https://graph.microsoft.com/People.Read%20https://graph.microsoft.com/User.Read%20offline_access&redirect_uri=https://pivot.claude.ai/auth/callback
```

The endpoint is `https://login.microsoftonline.com/organizations/v2.0/adminconsent`. The `scope` parameter, which lists the requested permissions, names Mail.ReadWrite, Calendars.Read, People.Read and User.Read, each with the prefix `https://graph.microsoft.com/`, followed by offline_access. The URL also carries `client_id=c2995f31-11e7-4882-b7a7-ef9def0a0266` and `redirect_uri=https://pivot.claude.ai/auth/callback`.

*The alternative when policy blocks it.* An organization whose policy forbids consenting to a third-party app can register its own single-tenant Entra app. That app needs the same five delegated Graph permissions (Mail.ReadWrite, Calendars.Read, People.Read, User.Read, offline_access) and needs admin consent granted on it. Its client ID is then passed as `graph_client_id` when the Outlook manifest, the add-in's configuration file for Outlook, is generated. Data moves the same way under this arrangement, but the approval sits under the organization's app rather than Anthropic's.